The cold-start-interview skill in `legal-builder-hub` (anthropics/claude-for-legal) instructs Claude to build a fresh practice profile from the user's answers only. Setup does not read personal Claude history, other conversations, or the CLAUDE.md file in the home directory. When something relevant came up earlier in the same conversation, such as the user mentioning their firm or team, Claude is to ask before folding it in. Nothing enters the configuration unless the user types or approves it.